Harness is a plugin listed in the Claude marketplace, at claude.com/marketplace/plugins/harness. Its listing carries the tagline "Build, Ship and Secure your apps on Harness Platform" and offers an "Add to Claude" link. The plugin connects Claude to the Harness Platform, and the listing says that Claude acts directly on Harness when a user makes a request in conversation.